`claudeAiImport.exportEnabled` is a Claude Desktop setting for third-party (3P) deployments, added in v1.32352.0 (2026-08-17) and off by default. When it and `claudeAiImport.enabled` were both `true`, users could export the computer's chats, Cowork tasks, and Code sessions from Settings > Import & export. The export was a zip that another install could import.